A lab head is drafting a methods paragraph and needs to state, in order, what happened to the data when her student merged three studies. The student used `integrate_datasets`, the complete pipeline in the scRNA-seq integration reference of the scvi-tools skill in Anthropic's bio-research plugin. The function adds a batch label to each dataset, joins them with `sc.concat` from scanpy, and stores counts in `adata.layers["counts"]`. It then keeps only highly variable genes chosen with batch taken into account:

```python
sc.pp.highly_variable_genes(
    adata,
    n_top_genes=n_top_genes,
    flavor="seurat_v3",
    batch_key=batch_key,
    layer="counts"
)
adata = adata[:, adata.var["highly_variable"]].copy()
```

Model training comes next. Afterward the function stores the model's latent representation in `obsm`, computes neighbors on it with `sc.pp.neighbors`, and runs UMAP and Leiden clustering with `sc.tl.umap` and `sc.tl.leiden`.